**Q: I heard messages to background agents in Claude Code get through faster now. I'm guessing that's because the agent's current command gets killed so it can read the message?**

A: The faster delivery is real, but the command isn't killed. Claude Code 2.1.317 changed SendMessage, which is used to send a message to an agent, so that a message to a running background agent arrives earlier. To make that happen, the command the agent is running moves to the background, and it does so without being stopped.